**Which keys can go in `configs` for the computer toolset? Is it the same list as the browser one?**

It's a different, shorter list. For the Claude Messages API computer toolset (`computer_toolset_20260801`), `configs` holds overrides keyed by member name, and there are 17 members:

- Keyboard: `type`, `key`, `hold_key`
- Mouse: `left_click`, `right_click`, `middle_click`, `double_click`, `triple_click`, `left_click_drag`, `left_mouse_down`, `left_mouse_up`, `mouse_move`, `cursor_position`, `scroll`
- Screen and timing: `screenshot`, `zoom`, `wait`

Browser toolset members such as `navigate`, `hover` and `scroll_to` are not on this list, and `cursor_position` is listed for the computer toolset only. All 17 are enabled by default, and a member without a key keeps its defaults.